Marcus, who handles internal communications at an insurance brokerage, has sent four company-wide emails about Claude. The claims team and the finance team both replied with the same question: what would we use it for in our own work? Marcus does not do their jobs, so his examples fall flat.

Claude Academy's advice to admins for this problem is to identify and enable champions. The recommendation is to recruit champions in each department who model real workflows and drive adoption from inside the team. For Marcus, that means finding someone in claims and someone in finance who will show colleagues how they use Claude on the department's actual tasks. The "Set up and govern Claude" page on Claude Academy lists this under "Identify and enable champions," with a link labeled "Build your program."